# Review questions on the Claude web search tool, with answers

These questions concern responses from the Claude Messages API when a request includes the web search tool.

**A request with a very long `allowed_domains` list produces a search error. Which `error_code` is likely?**
The likely code is `request_too_large`, which means that the search request is too large and typically results from a long domain filter list. It differs from `query_too_long`, where the query itself is over the maximum length, and from `invalid_tool_input`, where the search query parameter is invalid.

**Which codes concern limits on use, and which one signals a fault inside the service?**
An exceeded rate limit gives `too_many_requests`, and going over the maximum number of web search uses gives `max_uses_exceeded`. An internal error gives `unavailable`.

**Why does a `server_tool_use` block have a `caller` field?**
The search ran through dynamic filtering, in which Claude filters results with code. That needs `web_search_20260209` or later, with Claude 4.6 and later models or Claude Mythos Preview. The field appears on each nested `server_tool_use` and `web_search_tool_result` pair and names the code execution call behind it. The code execution tool's own result blocks are in the response as well.

**A continuation after `pause_turn` returned a 400 error on a request that enables Resumable Messages. What is a possible cause?**
The resumption token may be missing. With this beta feature enabled, a paused turn is continued with its token, and a continuation request without one can return a 400 error.

**May an app hide sources from its users?**
Output shown directly to end users must carry citations to the original source. For output that is modified first, including by reprocessing or combining it with your own material, display citations as appropriate after consulting your legal team.